**The error "cursor does not match current query parameters"**

This 400 appears when a client alters `user_ids[]`, `status[]` or `actor_ids[]` partway through a listing and then passes an old cursor. The fix is a new sequence from page one. In a correct sequence the filters stay fixed, the first response holds up to `limit` rows, and its `next_page` value goes back untouched as `page` until `next_page` comes back null. The string should never be parsed, edited or hand-built. This opaque cursor paginates `GET /v1/organizations/spend_limit_increase_requests` and `GET /v1/organizations/spend_limits/effective` in the Claude Enterprise Admin API, a public beta for Enterprise plans with usage credits enabled.